`tool_addition`, `tool_removal` and `clear_at` go together with mid-conversation `role: "system"` messages on the Claude API, so a model that doesn't accept those messages doesn't accept these features either. The Mid-conversation system messages page lists the models with support. A model missing from that list, Claude Sonnet 5 for example, takes neither the system messages nor the three features. This matters when a route moves a conversation that already uses them onto such a model.